**What headers come back on a Compliance API file download?**

The Claude Enterprise Compliance API's file content endpoint returns a chunked binary stream with these headers:

* `Transfer-Encoding: chunked`, which is always set.
* `Content-Disposition: attachment; filename*=utf-8''<percent-encoded filename>`, giving the file name in RFC 5987 extended form. Every name uses this form, including plain ASCII names.
* `Content-Type`, the MIME type recorded for the stored content. For a document that claude.ai stored as extracted text, it can still name the original document format.
* `Content-MD5`, the MD5 digest of the bytes served, base64-encoded as RFC 1864 specifies.